**Two packages behind tracing code in the Anthropic Java SDK**

Java code that customizes OpenTelemetry tracing of Claude API calls draws on two packages of the Anthropic SDK, which matters when fixing an unresolved import. The general request options class for a single call comes from the core package, and the tracing classes come from a subpackage of it. Written out, the first is `com.anthropic.core.RequestOptions`. The subpackage is `com.anthropic.core.opentelemetry`, which contains `OpenTelemetryOptions`, `OpenTelemetryContentMode` and `OpenTelemetryRequestOptions`.

```java
import com.anthropic.core.RequestOptions;
import com.anthropic.core.opentelemetry.OpenTelemetryRequestOptions;
```